**A chat completions stream that ends without `[DONE]`**

A stream from `/v1/chat/completions` on the Claude API can return status `200`, deliver part of a reply, and stop with no `[DONE]`. Inspect the final `data:` line. If it contains an OpenAI error object whose `error.code` is `billing_error`, a billing problem at the linked customer's organization cut the reply, usually exhausted credit and possibly a suspension. In Claude Platform linked billing (beta), this is the streamed form of the error `linked_organization_billing_unavailable`.